# Questions and answers: gateway aliases, token warnings and OAuth in Claude Desktop v4.29.0

These answers concern the managed configuration of Claude Desktop v4.29.0, released on 2026-10-27.

**Our gateway exposes a Claude model under an alias that Claude Desktop cannot identify. What helps?**
The release added `behavesAs` to entries of `inferenceModels`. It names the Claude model that stands behind such a Model ID, and the ID then receives that model's effort levels and limits.

**Does `behavesAs` affect only the entry that carries it?**
No. One entry with `behavesAs` is enough to stop sessions that Claude Desktop starts from reading a person's own `modelPicker` setting in Claude Code's settings.

**Which key was new in this release?**
It added `inferenceTokenWarningPercent`, an integer described as "Token limit warning". That is the MDM name, for plist or registry deployment. Local-file and bootstrap remote configuration use this JSON shape instead:

```json
{
  "appearance": {
    "tokenLimitWarningPercent": "<integer>"
  }
}
```

**Our identity provider refuses the OAuth `resource` parameter for a remote MCP server. Is there a switch?**
Yes. A remote entry in `managedMcpServers`, the key for managed MCP servers, accepts `omitResource` inside `oauth` as of this release. Setting it to `true` addresses that rejection, which Microsoft Entra ID reports as AADSTS9010010.

**What else must the entry contain for `omitResource` to work?**
It must have its client ID and a scope that names the API. It must also identify exactly one sign-in server in one of three ways: a tenant ID, one authorization server, or the pair of an authorization URL and a token URL. Without all of this, Claude Desktop does not load the server.